Retrying only inside an error handler leaves a gap in a Claude Managed Agents client. One failure mode is an exception from the stream, but another is silent: the server can close a quiet stream with no error at all. Both cases call for the same response whenever neither terminal condition was reached, meaning no `session.status_terminated` event and no `session.status_idle` event whose `stop_reason.type` differs from `requires_action`. That response is another run of the lossless reconnect procedure, which reopens the stream, fetches history via `events.list()` and deduplicates by ID.